**What does `provider_config` hold for an AWS KMS key in the Claude API?**

Our CMEK setup uses AWS KMS. When I retrieve the external key config, where do I see which key and role it points to?

Look in `provider_config`. The example response of the beta Get External Key endpoint (`GET /v1/organizations/external_keys/{external_key_id}`) shows an AWS key with four fields: `type` set to `"aws"`, `kms_arn` for the KMS key's ARN, `region`, and `role_arn` for an IAM role ARN.

```json
"provider_config": {
  "kms_arn": "arn:aws:kms:us-east-1:111122223333:key/abcd1234-5678-90ab-cdef-000011112222",
  "type": "aws",
  "region": "us-east-1",
  "role_arn": "arn:aws:iam::111122223333:role/anthropic-cmek"
}
```

Provider fields become effectively immutable once any workspace references the config, because existing encrypted data depends on it for decryption.